If Claude Desktop on 3P with Amazon Bedrock refuses to start a Code session in Windows Subsystem for Linux (WSL) under in-app AWS sign-in, check the app version, since earlier releases can behave that way. Also make sure the WSL distribution still mounts the Windows drive. Mounting is the default, and it is required because that drive holds the credentials file that Claude Code reads from within the distribution. The release from which in-app AWS sign-in supports WSL Code sessions is Claude Desktop 20.10192.0.